`client.Organization.ComplianceSettings` in the Anthropic Go SDK has two methods on the path /v1/organizations/compliance_settings. `Get` reads the organization's compliance settings with a GET request and takes nothing but a context: no ID and no params. `Update` changes the settings with a POST request and takes an `anthropic.OrganizationComplianceSettingUpdateParams` body. Each returns `(*anthropic.OrganizationComplianceSettings, error)`.

```go
client.Organization.ComplianceSettings.Get(ctx context.Context) (*anthropic.OrganizationComplianceSettings, error)
client.Organization.ComplianceSettings.Update(ctx context.Context, body anthropic.OrganizationComplianceSettingUpdateParams) (*anthropic.OrganizationComplianceSettings, error)
```